The single-workspace synchronous inference policy is a custom IAM Allow policy for Claude Platform on AWS. It is a suitable companion for the Deny-only Zero Data Retention (ZDR) lockdown, which blocks `CreateBatchInference` and `CreateFile` and grants nothing itself. The AWS managed policy `AnthropicInferenceAccess` is the other suitable companion. The statement below assumes AWS SigV4 authentication; an API-key principal also needs `aws-external-anthropic:CallWithBearerToken` allowed on `Resource: "*"`.

```json
{
  "Effect": "Allow",
  "Action": [
    "aws-external-anthropic:CreateInference",
    "aws-external-anthropic:CountTokens",
    "aws-external-anthropic:GetModel",
    "aws-external-anthropic:ListModels",
    "aws-external-anthropic:GetWorkspace"
  ],
  "Resource": "arn:aws:aws-external-anthropic:us-west-2:123456789012:workspace/wrkspc_01AbCdEf23GhIj"
}
```